**Q: I want to bind a null to one of my SQL placeholders in the Amazon Redshift Data API. I assume I can just send null as the parameter's value?**

No. NULL cannot be passed as a parameter, so write a literal `NULL` in the SQL instead. As the `redshift-api` skill reference in Anthropic's claude-tag-plugins repository lays out, `Parameters` is an array of `{"name": "x", "value": "..."}` objects, and the SQL refers to each one as `:x`. All values are strings, which Redshift casts to the column's type, so even a number goes in quotes:

```json
"Parameters": [
  {"name": "start", "value": "2024-01-01"},
  {"name": "limit", "value": "100"}
]
```

Parameter names are case-sensitive and must match `[0-9a-zA-Z_]+`.